A logistics company wants Claude to fill out customs forms across a browser and a spreadsheet program. The developer has an API key and has added `{"type": "computer_toolset_20260801"}` to the `tools` array, and now asks what Claude will actually be clicking on.

Declaring the computer use toolset is only the API side. Computer use requires a sandboxed computing environment where Claude can safely interact with applications and the web. That environment has five parts:

1. A virtual display, which renders the desktop Claude receives as screenshots.
2. A desktop environment, which provides a consistent graphical interface.
3. Applications that Claude uses to complete tasks.
4. Tool implementations, the code that turns Claude's requests into real operations.
5. An agent loop, the program that sends actions to the environment and returns results to Claude.

The developer's application runs every call in this environment, which the company controls.